The tier decision record is one output of the `custom-connector` skill in Claude for Manufacturing. It states which rung of the skill's seven-tier access ladder was chosen, why, what was ruled out, and what the customer gives up by not being one rung higher. The record lives in the connection plan, `connector-output/connection-plan.html`, along with each rung and the call that checked it. Claude's reply names that file and leads with the recommendation, the status, three questions and a manual/export/API comparison.